A developer looking for the API call that creates a Zoom Video SDK session ahead of time does not need one. The first participant to join triggers creation, and the session is identified by the topic carried in that participant's JWT, the `tpc` claim. The Zoom plugin for Claude (anthropics/knowledge-work-plugins) marks this as an important difference from Zoom Meetings in its Video SDK authorization reference.